Counting the items on a page is an unreliable way to decide when to stop reading from the beta Safety Cases API, part of Anthropic's Compliance API. More results can follow a page with few items or none, whether you're listing Safety Cases or Safety Notices (Anthropic's messages to your organization). The stopping condition comes from the response's `next_page` field: pass it back as `page`, and finish when a response returns it as `null`.